**Q: Which everyday business or job documents can Basic Docs produce in Claude, and in what format?**

A: That is the job of `basicdocs-documents`, one of the components of the Basic Docs plugin on the Claude marketplace. Its description names six kinds of document: an invoice, a receipt, an estimate, a timesheet, a résumé and a cover letter. The content comes from what the person says in the chat. The result is a PDF made on basicdocs.app, which the person checks and downloads.